The steer "generalize, don't memorize" goes to the analyzer subagent that proposes changes while a Claude-powered app is hill-climbed against a fixed eval. It asks for a prompt change that describes what the app does wrong, the failure behavior, and leaves out the particular content of the failing cases. Pasting specific nouns or phrases from train cases into the prompt is the fastest route to overfitting, where the train score improves and the held-out cases gain nothing.